A support team lead asks Claude in her Slack channel to draft a reply to a customer. No draft comes. What she gets is a warning that starts: "The legacy Claude in Slack bot is retired effective October 5, 2026 and no longer responds in channels." She wonders whether the company's Slack was ever linked to Claude properly.

It was. In Claude Tag, this notice appears when the workspace is paired with the Claude organization but a setting called **Claude Tag version** has the value **Legacy (disabled)**, either for that channel or for its workspace. In that state Claude answers channel mentions with the retirement notice and skips the task it was given. Pairing again isn't the remedy. Someone with access to `claude.ai/admin-settings/claude-tag` needs to change the version to **New**, checking the **Advanced** tab on the channel's page and then on the workspace's page.